**A Claude marketplace plugin for closing the books**

Finance teams closing a period have to prepare accruals, roll balance-sheet accounts forward and explain why lines moved. The Claude marketplace on claude.com lists a plugin aimed at these three tasks, described with the tagline "Accruals, roll-forwards, variance commentary". That plugin is called Month End Closer, and its page sits at claude.com/marketplace/plugins/month-end-closer.